**Scope of a change: the reasoning step or the whole reply**

How much work a reply receives overall and whether reasoning comes before it are adjusted separately in the Claude API. The amount of work across the full response, from explanations to tool arguments, belongs to `effort`. Whether Claude first reasons in thinking blocks belongs to `thinking`. One case links them. When adaptive thinking is active, meaning Claude itself judges when and how much to reason, the frequency and depth of that reasoning count as part of the work that `effort` governs. Claude Sonnet 5.5 is one model that runs adaptive thinking by default.